Which models on Amazon Bedrock (bedrock-runtime) can pick up a paused turn with a resumption token? From the Fable family, Claude Fable 5.2, 5.1 and 5. From the Mythos family, Claude Mythos 5.2 and 5.1. From Opus, Claude Opus 5.5, 5 and 4.8. Claude Sonnet 5.5, Claude Sonnet 5 and Claude Haiku 5.5 complete the set. These are the models listed for the Resumable Messages beta of the Messages API on bedrock-runtime, where it works only with InvokeModel, never Converse, and only outside AWS GovCloud.